# What ships with a new MCP specification

Developers moving an implementation to a new version of the Model Context Protocol (MCP) receive more than the specification text. Implementation and migration guidance is published with it, along with release notes and an SDK readiness summary. All four items appear at the same point in the schedule, one month after the hard freeze. In the MCP release cycle, that point is the Release milestone.